**Seeing what changed since the previous TRES Finance collection cycle**

To see how holdings moved between the previous data collection cycle and the current snapshot, a TRES Finance user needs four extra columns: Previous Amount (T) and Amount Change (T) in tokens, and Previous Fiat Value ($) and Fiat Value Change ($) in fiat. One export in the Balance Reports category supplies them, keeping the Asset Balances pivot tabs of By Asset, By Wallet, By Platform, By Position and Cost Basis alongside 40 columns of raw_data. The tres-report-advisor skill for Claude Code catalogs that export as Balance Trends, API type `BALANCE_TRENDS`.